**The internal knowledge gap in AI coding**

Code can compile, pass its tests, and still fail to solve the problem it was written for. When the team at CodeRabbit, an AI code review platform, examined AI-generated pull requests across its customers, this was the failure mode it encountered most frequently, as Anthropic reported in an article on May 27, 2026.

David Loker, CodeRabbit's VP of AI, traced the cause to a point upstream of the model. Developers absorb knowledge as they gain experience and assume colleagues share it. They then extend that assumption to the coding agent. "We're not even aware that we're assuming those things," he said. Requirements that seem obvious go unwritten, and the agent supplies whatever it considers plausible, which often differs from what the developer had in mind.

Loker's own side project showed the pattern. After hours of iterating with an agent on a memory system, he asked how to use it and was told to pass in a user token. The product had no login page, because his specification required users without mentioning sign-in. Since further work accumulates before such a problem is noticed, he concluded that "in AI workflows, late validation can be very expensive."

A plan written before coding narrows the gap only at the right level of detail. CodeRabbit found that plans pitched too high still left the agent room to assume, reproducing the original problem, while plans that were too granular went stale as soon as the codebase changed. Reaching a workable level of abstraction took iteration, which the company's eval harness for plan quality made possible.